A freelancer has inherited a fragile billing script from a client. One wrong line could break the invoices, so she wants to see every change before it lands and to say no to the ones she dislikes.

Manual permission mode in the **Code** tab of Claude Desktop (Claude Code) is the choice for approving changes yourself. In this mode Claude asks before it edits a file or runs a command, and she sees a diff that lets her accept or reject each change.

She selects **Manual** from the mode selector under the prompt box or from the **Permission mode** option in the **+** menu, whichever appears. Its settings key is `default`, which is the value to give `permissions.defaultMode` in a settings file if she wants it as the default for new local sessions.